The preserved-thinking check, run by some Claude models, compares the conversation as the client sent it. Server-side context editing (clearing old tool uses or thinking) and server-side compaction (summarize and continue) therefore do not count as history edits. The same trim performed client-side does count, because it changes what is sent. On models that run the check, context editing is the safe way to clear old content in a Claude API conversation. Anthropic's Preserved thinking page lists which models run it.